`claude-opus-4-5-20251101` is the Claude API model ID for Claude Opus 4.5, which Anthropic deprecated on November 23, 2026. To migrate off it on the Claude API, a developer changes the model in their requests as follows:

```
claude-opus-4-5-20251101  ->  claude-opus-5-5
```

This pair of IDs applies to the Claude API only, since other platforms use their own model IDs.